The "Not on Custom roles" badge can appear on a delegate's row on the smart reports Manage access screen in Claude Enterprise. It means the person's access level changed after they were added as a delegate, someone allowed to run reports for assigned groups, departments, or cost centers. To resolve it, change their access level back in Organization settings > Members.